Subbly, the ecommerce platform with a plugin in the Claude marketplace, makes three claims in its listing about what it offers and who uses it. It says it provides everything needed to get started building an ecommerce website using AI and to grow the business. It says its users include both first-time entrepreneurs and established brands that are scaling. It also states that new users can get a free trial.